The path check in the Claude Tag gateway sample handles proxied path segments in three steps before the upstream URL is built: it decodes them, checks them for traversal (including multiply encoded forms), and re-encodes them to one unambiguous encoding. The check is deliberately conservative. Beyond traversal itself, it rejects every character that some class of upstream server is known to rewrite back into a traversal sequence. One such character is ":", which Windows/IIS-style servers strip along with the rest of an NTFS alternate data stream suffix.